**Why extra text appears around JSON, code and lists from Claude**

A developer who requests only JSON, a Python snippet or a bulleted list may get back a header, markdown formatting and some commentary as well. In documentation those additions are welcome, but an app that needs copyable output, or code that consumes the data directly, has no use for them. According to the Claude Academy course "Claude with Amazon Bedrock", the cause is Claude's default tendency to be helpful by explaining and formatting structured output. The course states this about Claude generally, without tying it to one model version.